**Worked example: starting the charter of an MCP Interest Group**

Suppose the Facilitator of a hypothetical Model Context Protocol (MCP) Interest Group (IG) named `example` sits down to write its charter. SEP-2149, a Final process proposal created 2025-01-15 and kept as accepted without later changes, obliges every IG and every Working Group (WG) to maintain one that follows its template.

**Location.** Charters are MDX files at `docs/community/<group-name>/charter.mdx` in the modelcontextprotocol repository, so this one goes to `docs/community/example/charter.mdx`. The Facilitator starts from the copyable template at `docs/community/charter-template.mdx` and also adds the new charter to `docs/docs.json`.

**Opening sections.** The template begins with Group Type, which declares Working Group or Interest Group. The Mission Statement follows, in 2-3 sentences:

```markdown
## 1. Group Type

Interest Group

## 2. Mission Statement

The Example IG explores the problems that arise when MCP is deployed
across diverse environments. Those problems touch the work of several
groups, so they need cross-cutting collaboration. The IG facilitates
discussion and knowledge-sharing on use cases and requirements.
```

Each sentence does one job. The first names the problem space and the second explains why cross-cutting collaboration is needed. The third says what discussions and knowledge-sharing the group will facilitate, which is what the template asks of an IG. A WG would use that sentence to name the concrete deliverables it will produce.

**What stays out.** A charter records only what is specific to the group. The governance rules in Part 1 of SEP-2149, such as meeting requirements and escalation, apply automatically, so the Facilitator does not need to copy them in. Sections marked **(WG only)** are mandatory for WGs and optional for IGs, so this charter may skip them.